Marisol is a second-year law student in a housing clinic, and she needs a first version of a tenant's answer to an eviction. She wonders whether an AI tool could produce one she can file directly.

The draft skill of the legal-clinic plugin, in Anthropic's claude-for-legal GitHub repository, handles the first part only. It produces a first draft of a common clinic document, such as a motion, letter, petition or declaration. It works from practice-area templates (asylum applications, eviction answers, protective order petitions, demand letters) and applies jurisdiction-aware formatting.

Marisol cannot file the result as it stands. The skill says, "Every draft is explicitly a starting point." It is not final work product. She analyzes and revises the draft, and her professor reviews it before anything goes anywhere.